Encryption at rest for certain data that Claude stores can use a key that lives in the customer's cloud instead of one held by Anthropic. Three key services qualify as the key's home: AWS KMS, Google Cloud KMS and Azure Key Vault. The customer creates the key in whichever of these it chooses, and Anthropic performs the encryption with it. This arrangement goes by the name customer-managed encryption keys, abbreviated CMEK.